A user who asks Claude on iOS to draft a text to a friend should not count on Claude reading that friend's details from the device's address book. Claude can write the message, preview it, and open it pre-filled in Messages, where the user reviews and sends it. What Claude lacks here is direct access to contacts, which is one of the listed limitations of the Claude app's iOS integration.